**Is `json_schema_extra` safe on Pydantic models I use with Claude?**
*We tag fields with `x-order` for our form renderer.*

It depends on how the schema reaches the Claude API. Pydantic's `json_schema_extra`, like Zod's `.meta()` and ArkType's `.configure()` in TypeScript, can add keywords that aren't JSON Schema, and structured outputs answer most of those with a 400 error naming the keyword.

For JSON outputs, where Claude's response itself follows your schema, the Python and TypeScript helpers move such keywords into `description`, so `x-order` no longer appears as a keyword. Strict tools (`strict: true`) and raw schemas get no such treatment: the keyword stays until you remove it. On Claude 5.5 and earlier models, some rules and limits differ.